`ant apply` (in `ant` CLI version 1.30.0 or later) handles deployments as one of its six file-declared resource types, together with agents, environments, skills, memory stores and vaults. Claude Managed Agents scheduled deployments can therefore be managed as code: the developer describes a deployment in a repository file, runs the command, approves the plan and commits `claude-lock.json`. That lockfile records the ID of the resource each file created, so later runs update the same deployment. If a CI run's lockfile never reaches the default branch, the next run creates the new resources again, scheduled deployments included, or refuses to apply if the first run also updated a resource.